**Q: Quick one. I need adoption data on how staff use Claude in Claude Enterprise, and separately our token bill. Same endpoint family?**

Two different ones. The Analytics APIs report either Claude Code use or how people use Claude in Claude Enterprise, so they answer the adoption question. Token usage and cost belong to the Usage and Cost Analytics API, which works for both Claude Console organizations and Claude Enterprise organizations.

The names are close, so sort by the question being asked: how people or Claude Code users work with Claude goes to the Analytics APIs, and tokens and money go to the Usage and Cost Analytics API. Both start from an admin credential, meaning an Admin API key or token.